# Why a grant test proves one success and three failures

Confidence in a workload authorization grant (beta, self-hosted Claude Managed Agents) comes from sessions, run in a fixed order. A grant is the JWT that the server signs for an agent and exchanges for an OAuth token, and a `wag` vault credential is what invokes it. The validation endpoint for OAuth credentials can't test this credential type, so it returns a `400` error.

The first session shows that access works. It starts with only the vault that holds the `wag` credential and asks for an MCP tool, with the call confirmed if it waits. Its events must include `agent.mcp_tool_result` carrying the tool's answer.

The second session shows that the vault was responsible. With no vault, the same request must produce a `session.error` event that shows `no credential is stored` for this MCP server's entry.

The third session checks identity. It uses an agent unknown to the authorization server, with the same entry and vault. The fourth checks scope: the allowed agent runs with a test vault whose credential adds only an existing scope that the agent can't have.

Evidence for those last two sits in the servers' logs, found by session ID. Each needs a `cause` of `grant_refused`. The `answer` is `invalid_grant` for the unknown agent and `invalid_scope` for the extra scope. One alternative exists, for the fourth session alone: it passes if the administrator confirms having issued its token without that scope.

Any failure resets the series. Fix the cause, wait 5 minutes, and run all the steps again in new sessions before agents rely on the grant.